The Compliance API on Claude Platform retrieves audit and activity data for an organization. Access depends on the type of key used. A Console Admin API key, the credential starting with `sk-ant-admin...` that members with the admin role provision for the Admin API, reaches only part of the Compliance API, so holding one does not give access to all of it.